An organization may want the spans from one workspace delivered to more than one OpenTelemetry destination. The Claude API allows this overlap, since a workspace can fall within the coverage of multiple destinations at once. If two destinations both cover a workspace, each gets the workspace's spans for as long as it stays enabled. These overlapping targets are the telemetry destinations managed by the beta endpoints under `/v1/organizations/telemetry_destinations`.